Yuki, a travel writer, wants current ferry schedules and hunts around Claude's message box for a switch that lets it look things up online. She finds none and assumes the ability is gone.

In the unified Claude experience, where chat and Claude Cowork are a single conversation, web search has no toggle to turn on. Claude searches the web when doing so helps, so Yuki simply asks her question about the ferries.

Organizations have one control over this. On Team and Enterprise plans, an Owner can turn web search off for the whole organization. If Yuki were using a publisher's Team account and Claude never searched, an Owner would be the person to ask. Longer tasks that search the web generally use more of a plan's usage limits than a quick question does, and she can check hers in **Settings > Usage**.